**Tracing a sentence in the answer back to its document**

In a Messages API reply from a model such as `claude-opus-5-6`, a text block that draws on a retrieved passage can carry a `citations` array naming the passage's source and title. Connecting text, like an introductory line, may have none. The switch behind this behavior sits on the input side, on each `search_result` block in the request:

```json
"citations": { "enabled": true }
```

Two exceptions apply. When the prompt demands JSON and nothing else, the reply might have few or no citations. In Managed Agents, `agent.message` events omit citations even with this setting on.